**Q: I thought Claude Code on Linux meant either a curl script or npm. Are there really no proper distro packages?**

There are. Claude Code publishes repositories for three package managers: apt for Debian and Ubuntu, dnf for Fedora and RHEL, and apk for Alpine Linux. All of them are signed with the Claude Code release signing key, and you should verify that key before trusting it.

Every repository comes in two channels. `stable` carries a version that is typically about one week old and skips releases with major regressions; it fits most users. `latest` carries each release as soon as it ships. One thing to plan for: packages installed this way don't auto-update through Claude Code, so updates come through your normal system upgrades.